Which Kubernetes object holds the certificates for a given MCP tunnel stack in Claude Enterprise? Look at what the install is called. If you named an Argo CD Application `mcp-tunnel-3`, the setup component writes to a Secret called `mcp-tunnel-3`. The same match holds on Helm when you give a new install its own name for both the release and the namespace: the certificates' Secret receives that name too.